Compaction, the beta Claude API feature that summarizes earlier conversation context on the server, works with a defined set of models. The supported ones are Claude Fable and Claude Mythos in versions 5, 5.1 and 5.2, Claude Opus from 4.6 onward, and Claude Sonnet from 4.6 onward. A model such as `claude-opus-5-6` falls inside that range.